Budgets and forecasts usually depend on formulas and on input from more than one person. Claude has a named kind of artifact for this case: a spreadsheet in which the person who asked, their teammates and Claude all make edits together. Using it requires a paid plan, and it is a beta feature. Its name is Claude Sheets.